Four wordings that end in "with Claude" and two that begin with "Link your Claude" make up the label choices for one button. The first group is "Log in with Claude", "Continue with Claude", "Sign up with Claude" and "Sign in with Claude". The second is "Link your Claude identity" and "Link your Claude account". Any of the six may appear on the sign-in button of Claude Platform OAuth, a service that is in beta.